A freelance developer, Amara, has her tools installed and a client waiting for in-app meetings, but she has no clear list of what to build. The Zoom plugin in Anthropic's knowledge-work-plugins repository gives a minimal setup checklist for the Zoom Meeting SDK on Electron, in five steps:

1. Add the Meeting SDK Electron package and native artifacts.
2. Wire preload/main process APIs for SDK invocation.
3. Implement a secure backend endpoint for JWT (JSON Web Token) generation.
4. Add app-level init/auth/join lifecycle handlers.
5. Add structured logging around SDK callbacks and error codes.

The list covers both sides of Amara's project. The third step is server work, while the package, the process wiring and the handlers for initializing, authenticating and joining belong to the Electron app. Logging of callbacks and error codes counts as part of the minimal setup too.